Execution, not creation, is where enterprise marketing teams struggle, in the view of one founder in the field. He also argued that "existing software tools don't understand or integrate with the workflow context needed to solve it." The speaker was Anish Chadalavada, who co-founded Gradial, an AI-native platform that carries campaigns from brief to launch. His remarks appear in Anthropic's case study on Gradial's use of Claude Opus 4.7.